Where a request runs determines what to do with fast mode during a move to Claude Fable 5.2:

- On a platform or hosting option whose fast mode availability lists the model, Messages API requests retain `speed: "fast"`.
- On any other platform or hosting option, and in Claude Managed Agents, the setting comes out.
- In Claude in Microsoft Foundry, the setting also comes out, and traffic goes to a `claude-fable-5-2-fast` deployment.

No beta header is required. Sending `fast-mode-2026-02-01` on the Claude API remains harmless, since those requests keep working.